**Limiting a rule to a placement**

A rule that applies only in New Jersey needs a fact that no ad image or headline contains. In the Claude Cookbook's moderation pipeline ("Content policy enforcement with Claude"), a rule's scope can test such a value:

```json
{"field": "state", "op": "eq", "value": "NJ"}
```

Claude does not extract `state`. The platform already has it, along with `country`, `channel` and `advertiser_tier` (`managed` or `self_serve`), and the calling code supplies them with each verdict request. These placement facts are defined apart from the extraction schema, in the smaller context schema.